**Q: A coworker told me Claude calls made through Apple's Foundation Models framework are covered by Apple, so we never set up payment with Anthropic. Is that right?**

Your coworker is mistaken. Usage through Claude for Foundation Models, the beta Swift package that exposes Claude inside Apple's framework on the OS 27 betas, is charged to your own Anthropic account. The rates are standard API pricing. Requests go from your app to the Claude API without passing through Apple. Your Anthropic organization therefore needs one of two things in place: an available credit balance or an active billing method. Set up either one before you start sending requests from the app.